**Where "Analysis failed" comes from**

A Slack thread message that starts with "Analysis failed:" and continues with an exception type and its text means that the Claude Cookbook's Slack data analyst bot caught an error. It can appear on the first request, while the Claude Managed Agents session is being set up and run, or on a later follow-up turn. Both paths in the Python code are wrapped in `try/except`, and the `except` branch, with the exception bound to `e`, calls `app.client.chat_postMessage` as shown.

```python
app.client.chat_postMessage(
    channel=channel, thread_ts=thread_ts, text=f"Analysis failed: {type(e).__name__}: {e}"
)
```